Rafael is building a linting plugin and keeps his test catalog in a folder called `my-marketplace` inside his project. To try it out, he types `/plugin install ./my-marketplace` in Claude Code and receives a message of the form `Marketplace "<name>" not found`, even though the folder exists.

A marketplace is a catalog that Claude Code installs plugins from. Giving `/plugin install` only a path produces this message. The fix is to name the plugin in the command and pass the path with the `--marketplace` option. From his shell, with a plugin named `lint-rules`, that looks like this:

```shell
claude plugin install lint-rules --marketplace ./my-marketplace
```

A local path used as a marketplace source has to start with `./`, `../`, `/`, or `~`, so Rafael keeps the leading `./`.